# Briefing: Claude in PayPal's Reviews, Sales Work and Small Business Training

**Subject.** This briefing summarizes part of "Scaling AI for over 12K employees," a Claude customer case study about PayPal published on claude.com. All results below are as that case study reported them.

**Company context.** Hundreds of millions of consumers and merchants use PayPal's digital payments network, which is one of the largest in the world. Because PayPal is a globally regulated financial institution, its technology is built and shipped to satisfy compliance requirements that are both heightened and complex.

**Review work.** Three processes were named as enhanced with Claude: merchant underwriting, compliance review, and deal cycles. Two improvements were reported for them. Review efficiency went up, and data that had been scattered across multiple siloed tools was consolidated. Reviews that used to take hours were finished in a fraction of the time, though the case study gave no exact duration.

**Sales work.** PayPal's sales team began using a custom-built plugin in August 2025. The plugin was made for two specific jobs, pipeline management and account risk review. The reported time saving was an average of 45 minutes per sales team member per week, a number that applies to the sales team and not to all PayPal employees.

**Partnership with Anthropic.** Beyond its internal use of Claude, PayPal is a partner on Anthropic's AI Fluency for Small Business course. The course helps small business staff build practical collaboration skills, whether they work in customer interactions, back-office management, supply chain operations, or leadership.